**Q: Since Claude Code works with zero data retention, I assumed Claude for Excel does too. Did I get that wrong?**

You did. Claude for Excel is not currently eligible for zero data retention (ZDR), the arrangement that keeps prompts and responses from being stored at rest after a response is returned, except where needed to comply with law or combat misuse.

Claude Code's eligibility doesn't carry over. Claude Code qualifies under two offerings: a Commercial organization's Legacy ZDR arrangement for the Claude API, when used with pay-as-you-go API keys, and ZDR for Claude Code on Claude Enterprise, once Anthropic has enabled it for the organization. Neither one makes Claude for Excel ZDR-eligible.